**tres-report-create skill**

The tres-report-create skill belongs to the TRES Finance plugin, a blockchain accounting plugin for Claude Code kept in the anthropics/claude-plugins-community GitHub repository. It generates any TRES Finance report end-to-end through the tres-mcp MCP server, sending GraphQL to the BFF, the server that answers those queries. The skill picks the report, triggers the export, verifies that a report row was created, polls until the status is `DONE`, and returns the presigned download `link`. Downloading and analyzing the file afterwards is optional.